Four conditions describe the smooth case of adding an email thread to a HubSpot deal. One clear deal association avoids fuzzy matching, and an existing contact avoids the creation flow. A descriptive subject, such as the made-up "Acme Q2 pricing follow-up", can serve unchanged as the activity title. The logged summary keeps to decisions and numbers, such as 50 seats at USD 360/seat, instead of transcribing the whole thread. Together they are why the log-email example in the crm-autopilot skill of Anthropic's small-business plugin is called the happy path.